Incomplete reporting of restrictions and bans is the tradeoff to weigh when picking a home for end customers' user profiles. Requests sent to Claude Models on Google Cloud (Google managed) or Amazon Bedrock use profiles created on another platform, usually in a Claude API organization. A second choice is permitted, but profiles kept there may leave a restriction or ban unreported. That second choice is an organization on Claude Platform on AWS.